**Q: Am I right that the ip-legal cease-desist skill works backward from the other side's date to set our own?**

Yes. When the `/ip-legal:cease-desist` skill in Anthropic's claude-for-legal repository triages a cease-and-desist letter you received, it sets an internal decision deadline apart from the deadline that the sender stated. The skill describes that internal date as typically the stated deadline minus enough time to draft, review and approve a response. It gives no fixed number of days, so the gap depends on how long those three tasks take. The skill tells Claude to flag the internal date on the calendar, and the triage memo records it on a line labeled "Our internal decision deadline."